**A question the engineer answers before tokens are created**

Will this deployment need a setup token? The Owner creating tokens in claude.ai for a Claude Enterprise MCP tunnel depends on the engineer for that answer. The engineer checks **Your own server certificate**, then **Your own CA**, and takes whichever fits first. Only when neither fits does **Setup token** apply. Landing on one of the first two means no setup token gets made; that pair goes by the name "your own certificates."